**Q: I keep hearing people mention a CLAUDE.md file for Claude Code. What is it, and do I have to load it myself each time?**

CLAUDE.md is an ordinary Markdown file that you add to the root of your project. Its job is to give Claude Code persistent memory about that project, so what you've written down about the codebase carries over from one session to the next. You don't load it by hand: Claude Code reads the file automatically whenever you start a session. A useful way to picture it is as an onboarding script for your codebase, the briefing a newcomer gets before touching any code. Put the file named `CLAUDE.md` in the project's root directory, open Claude Code there, and the information is picked up.